**`ClaudeAgentOptions` for tool search with a remote MCP server (Python)**

In the Python Claude Agent SDK, `ClaudeAgentOptions` carries the remote server in `mcp_servers`, a wildcard in `allowed_tools` that pre-approves all of that server's tools, and `auto:5` in `env`, which activates tool search when deferrable definitions reach 5% of the context window. The loop prints `message.result` for a successful `ResultMessage`. It sits in try/except because a single-shot `query()` raises after yielding an error result. Substitute your own server URL.

```python
import asyncio
from claude_agent_sdk import query, ClaudeAgentOptions, ResultMessage


async def main():
    options = ClaudeAgentOptions(
        mcp_servers={
            "enterprise-tools": {
                "type": "http",
                "url": "https://tools.example.com/mcp",
            }
        },
        allowed_tools=["mcp__enterprise-tools__*"],
        env={"ENABLE_TOOL_SEARCH": "auto:5"},
    )

    try:
        async for message in query(
            prompt="Find and run the appropriate database query",
            options=options,
        ):
            if isinstance(message, ResultMessage) and message.subtype == "success":
                print(message.result)
    except Exception as error:
        print(f"Session ended with an error: {error}")


asyncio.run(main())
```